An existing harness that saves eval output in its own folder structure needs no reorganizing to get a hillclimb report from the Claude API skill's tooling. Two steps cover any layout that differs from `.claude/hillclimb/<flow>/`: convert the files into a dict conforming to the hillclimb state schema (v2), then hand it to the renderer, using the one-liner found in `build-report.mjs`. The converting function is called a custom adapter, and it honors a single contract.

```
adapter.load(path) -> dict
render.render(state)
```